**Where pr-review-crew keeps its steps, its pull request handling and its one-session setup**

To find out what each Claude agent in the pr-review-crew quickstart reads, or how the pull request, its copies, diff and settings are handled, open `repo.py`. The setup that uses one session has a file of its own, `solo.py`. For the steps the crew goes through, the setups for those steps and the command line, the file to read is `pipeline.py`. All three are in the `pr-review-crew` folder of anthropics/claude-quickstarts.